**How to attribute a Claude Messages API request to an end customer**

Attribution means telling Anthropic which of your end customers a Claude API request is for. It relies on a user profile, a per-customer record whose ID starts with `uprof_`.

1. **Look up the ID on your side.** Find the signed-in end customer in your own records and read their user profile ID there. Do not accept it from anything their client sends, since that would let one customer submit requests under another customer's profile.

2. **Send it on every request for that customer.** The ID travels in the `anthropic-user-profile-id` header. The value is the `uprof_` ID; your internal customer identifier does not go there.

3. **Let the SDK write the header.** In the Anthropic Python SDK, set `user_profile_id`:

```python
client = anthropic.Anthropic()

message = client.messages.create(
    model="claude-opus-5-6",
    max_tokens=1024,
    messages=[{"role": "user", "content": "Hello, Claude"}],
    user_profile_id=profile_id,
)
```

   Java spells this `.userProfileId()`, PHP uses `userProfileID`, both C# and Go use `UserProfileID`, and the `ant` CLI takes `--user-profile-id`.

4. **Do it in one place.** A gateway or an API client wrapper that all requests pass through is the right home for this logic.

5. **Optionally name the individual.** A company's profile represents the whole company. When a request comes from one person you can identify, you may also put an identifier for them in `metadata.user_id` on the Messages request. This is the request's own `metadata` object, which is separate from the `metadata` field stored on the user profile.

If the header is absent, the request is attributed to no end customer. If its value is malformed or unrecognized, the Claude API refuses the request with a `400`.